A sales operations lead uses Claude Cowork every morning to update deal records through a connector. Each new task asks him to approve the same updating tool again, and his team has started to complain about the repeated clicks.

On Team and Enterprise plans, this is controlled by the organization setting **Allow "Always allow" for connector tools**. It decides whether members can skip per-task approval for write-capable connector tools in Cowork, such as the one that edits his records. The setting is off by default, which explains the prompts in an organization that has never changed it. It is located in **Organization settings > Cowork**, under **Permissions**. He can ask for it to be turned on there. On Enterprise plans it works alongside custom role grants, and the most restrictive layer wins.